Marisol tutors high school chemistry and uses Claude Free between lessons. After a semester her chat history is crowded: three chats about titration look alike, and a dozen practice chats are no longer useful. She wonders whether she is stuck with the list as it is, or whether tidying is possible only on her laptop.

She can clean it up whenever she likes. On Anthropic's consumer products, such as Claude Free and Claude Pro, users can delete or rename their conversations with Claude at any time. This works on the web at claude.ai, in Claude for iOS and in Claude for Android. Marisol can give the titration chats distinct names with "Rename" and remove the practice chats with "Delete," which asks for confirmation. Commercial products, such as Claude for Work and the Claude API, are covered by separate guidance.